**Keys the Enterprise Admin Console can't set**

The Enterprise Admin Console, where administrators edit the configuration of Claude Desktop on third-party (3P) in a browser, does not set every configuration key. It can't set the keys that Anthropic fills in from the organization's settings. The organization's name is one example. This is one of several limits on what the console can set.